# Code review: adding a shared MCP server for Claude Code

A pull request adds a remote Model Context Protocol (MCP) server to the team's `.mcp.json`, and tells developers to run `export API_BASE_URL=""` if they want the default address.

```json
{
  "mcpServers": {
    "api-server": {
      "type": "http",
      "url": "${API_BASE_URL:-https://api.example.com}/mcp",
      "headers": {
        "Authorization": "Bearer ${NPM_TOKEN}"
      }
    }
  }
}
```

**Comment on the setup instruction.** An empty string still counts as set. Claude Code will expand the reference to nothing, the `url` becomes `/mcp`, and `claude mcp list` reports `'url' is not a valid URL`. Developers who want `https://api.example.com` have to unset `API_BASE_URL`.

**Comment on the header.** `NPM_TOKEN` will not be sent. In a remote server's `url` and `headers`, Claude Code reads certain credential variables as empty. The set includes Claude Code's own credentials (`ANTHROPIC_API_KEY` and `ANTHROPIC_AUTH_TOKEN`, for example), cloud provider credentials such as `AWS_BEARER_TOKEN_BEDROCK`, and other credentials in the environment such as `HTTPS_PROXY` and `NPM_TOKEN`. A name outside the set, like `API_KEY`, expands as written.

**Suggested change.** If this server is meant to receive the token, each developer copies it into a variable under a different name, and the header references that name:

```bash
export API_KEY="$NPM_TOKEN"
```

```json
{
  "mcpServers": {
    "api-server": {
      "type": "http",
      "url": "${API_BASE_URL:-https://api.example.com}/mcp",
      "headers": {
        "Authorization": "Bearer ${API_KEY}"
      }
    }
  }
}
```

In the revised entry, the address is `API_BASE_URL` plus `/mcp`, falling back to `https://api.example.com` as the base, and `API_KEY` supplies the bearer token.